Nothing in the logs looks wrong, yet the agent behind a used-bicycle pricing site never checks current listings online. Its developer opens the agent's definition, sees `web_search` and `web_fetch` listed, and rules them out as the cause.

That check is misleading. The site uses self-hosted Claude Managed Agents with `inference.provider` set to `gateway`, the team's own model gateway, in a format other than `anthropic-messages`. When the provider or gateway format doesn't support a web tool, the agent runs without it. No error appears, and the definition keeps listing the tool.

`web_search` needs `anthropic`, `vertex`, `foundry`, or a gateway with the `anthropic-messages` format. `web_fetch` needs the same, minus `vertex`. If the gateway has to stay as it is, the developer gives the agent web access through a custom tool or an MCP server, both of which work with every provider.